`client.Beta.Agents` groups the agent lifecycle calls for Claude Managed Agents in the Anthropic Go SDK's beta namespace: `Update`, `Archive` and `Versions.ListAutoPaging`. Each takes an agent ID. Sending events sits elsewhere, under `client.Beta.Sessions.Events`, where `Send` takes a session ID.

```go
// Agent ID
iter := client.Beta.Agents.Versions.ListAutoPaging(ctx, agent.ID, anthropic.BetaAgentVersionListParams{})

// Session ID
_, err = client.Beta.Sessions.Events.Send(ctx, session.ID, anthropic.BetaSessionEventSendParams{
    Events: []anthropic.BetaManagedAgentsEventParamsUnion{{
        OfUserMessage: &anthropic.BetaManagedAgentsUserMessageEventParams{
            Content: []anthropic.BetaManagedAgentsUserMessageEventParamsContentUnion{{
                OfText: &anthropic.BetaManagedAgentsTextBlockParam{Text: "Review the auth module"},
            }},
        },
    }},
})
```